**Chat Guide (zoom-meeting-sdk-windows)**

The Chat Guide, `examples/chat.md`, explains how to send and receive messages with the Zoom Windows Meeting SDK. It belongs to the zoom-meeting-sdk-windows skill, part of the partner-built Zoom plugin in Anthropic's knowledge-work-plugins repository. Its topics are rich text formatting (bold, italic, links), private messages and threading, and file transfer events. The skill lists it as the guide for developers who want to implement chat.